# Anatomy of an on-brand content prompt for Claude Cowork

The recommended prompt for producing marketing content in Claude Cowork is two sentences long:

```
Draft the content set for this campaign: a blog post, landing page copy, a three-email sequence, and ad copy in three lengths. Hold our voice and the approved messaging exactly, and note anywhere the brief was thin so I know what to fill.
```

It is meant to run against a working folder that holds the campaign brief, the brand guidelines and a few top-performing past pieces. Three parts of the wording do distinct jobs.

**The asset list.** The first sentence names the blog post, the landing page, the three emails and the three lengths of ad copy together. Because all of them are requested at once, each one draws on the same brief, and the campaign's message stays consistent from piece to piece.

**The voice constraint.** "Hold our voice and the approved messaging exactly" tells Claude that the guidelines are non-negotiable. The brand guide becomes a limit on what may be written instead of a source of inspiration. A reviewer then judges whether each piece fits, and does not have to rewrite its tone.

**The request for gaps.** A thin brief is one that lacks inputs the copy needs. "Note anywhere the brief was thin" asks Claude to report those places as an explicit list. The alternative is invented copy that covers the gap and has to be hunted down later. The closing words, "so I know what to fill," describe what the list is for: the marketer supplies the missing material.